**Q: I added an `agents` key to my Claude Code plugin's manifest and the agents in my `agents/` folder vanished. When I did the same with `skills`, nothing disappeared. Why the difference?**

The keys in `.claude-plugin/plugin.json`, the plugin's manifest, don't all treat their default folders the same way. Directories listed under `skills` are additive: Claude Code still scans `skills/` and loads the listed directories on top of it. The `commands` and `agents` keys are replacements. Once `agents` is set, it takes the place of the `agents/` scan, and once `commands` is set, Claude Code reads that key instead of scanning `commands/`. That explains what you saw: your skills kept loading from the default folder, while setting `agents` turned off the default scan for agents.